A teaching assistant for a database course can see a table in Snowflake with an all-lowercase name, yet a student's query selecting from it reports that the table doesn't exist.

Quoting is the first thing to check, according to the Snowflake SQL API v2 reference in the snowflake-api skill of Anthropic's claude-tag-plugins repository. Snowflake uppercases unquoted identifiers, so `my_table` and `MY_TABLE` name the same object. A quoted lowercase `"my_table"` is a different object altogether.

```sql
SELECT * FROM my_table;    -- same object as MY_TABLE
SELECT * FROM "my_table";  -- a different object
```

If the table was created with the quoted lowercase name, the student's unquoted query was looking for `MY_TABLE`. Adding the double quotes points the query at the object that exists.